A head of platform engineering at a logistics company opens her quarterly dashboard and sees that nearly every change her developers commit is now written with an AI assistant. She wants to report that rise to her executives as proof that the rollout worked.

Fiona Fung, Director of Engineering for Claude Code and Claude Cowork, cautioned against that reading in her Code w/ Claude SF 2026 talk on running an AI-native engineering org. She listed rising Claude-assisted commits among three numbers for leaders to track, but warned them not to confuse throughput, the volume of work produced, with success. In her words, "Throughput is one metric, but the real metric is measuring the thing you're trying to solve." Fung added that, with the right alignment, throughput can help solve problems faster. The report should therefore measure the problem the team set out to fix and treat commit counts as one input.